Announcing a new task in a user's own name and sending a due-date reminder with clickable buttons are two jobs that fall to different Zoom chat APIs. The announcement, "User created task #123", suits the Team Chat API because its messages appear from the user. The reminder, "Task #123 is due today [View] [Snooze]", goes through the Chatbot API, where a bot is the sender and buttons are available. This task management app is the example that the Zoom plugin's API Selection Guide (team-chat skill, anthropics/knowledge-work-plugins) gives for combining both APIs in one application.